**Forwarding of allowed requests by the Agent Proxy**

The self-hosted Agent Proxy for Claude Code forwards allowed requests from your network to services and hosts, whether they're inside that network or outside it. Today, bodies pass directly between the proxy and the host, except in relayed GitHub traffic, which goes through Anthropic. If the host is Anthropic's, the request, body included, reaches Anthropic or the provider that serves the site.